An agent working inside a Claude Managed Agents workflow run (beta) comes from one of two places. The workflow, a program written by the session's agent, may define it directly, which makes it an inline agent. Alternatively, it is a predefined agent that you made available by listing it. The list's name depends on the SDK: `PredefinedAgents` under `Workflows` in C# and Go, `predefinedAgents` under `workflows` in Java and PHP, and otherwise `predefined_agents` under `workflows`.